**Listing a gateway's models in the `/model` picker**

Claude Code can fill its `/model` picker with the models that an LLM gateway offers by asking the gateway's `/v1/models` endpoint as it starts up. The gateway must speak the Anthropic Messages format and be the target of `ANTHROPIC_BASE_URL`. Those models stay hidden, however, when a `modelPicker` lineup has `replaceBuiltInOptions` set, whether by the user or by an administrator. This opt-in feature is called model discovery.